# Forum Thread: "Does my workflow really have to commit back to main?"

**Question.** I run `ant apply --yes .` (`ant` CLI 2.24.0) in GitHub Actions to deploy Claude API agents. Our rules block direct pushes to `main`, and I worry that a bot commit will retrigger the workflow. Can I skip committing `claude-lock.json`?

**Accepted answer.** No. That lockfile records the ID of each resource created. If a run's copy never reaches your default branch, the next run creates the new resources a second time, and that includes scheduled deployments. If the earlier run also updated a resource, the next one refuses to apply instead.

For the push restriction, add a GitHub App to the ruleset's bypass list and set `token` in the `actions/checkout` step to the app's installation token.

For the retrigger, put `paths-ignore: [claude-lock.json]` on the push trigger, and the lockfile commit won't start the workflow again.

The final step looks like this, and the job needs `contents: write`:

```yaml
- name: Commit the lockfile
  if: always()
  run: |
    git diff --quiet claude-lock.json && exit 0
    git config user.name "github-actions[bot]"
    git config user.email "github-actions[bot]@users.noreply.github.com"
    git commit -am "Update claude-lock.json [skip ci]"
    git pull --rebase
    git push
```

**Follow-up.** Why commit after a failed apply?

**Reply.** A partial apply still records what it managed to create, and `if: always()` saves that record. The `git diff --quiet` line ends the step when nothing changed. `git pull --rebase` is there because `main` can move during the apply, which would get a plain push rejected.

One trap remains: this step commits only a lockfile that Git already tracks. Run the first `ant apply` on your own machine and commit the file before enabling the workflow.